**Accepted payment methods for Claude subscriptions**

Payment methods for Claude Pro, Max, and Ultra depend on where the subscription is bought. On the web, Anthropic accepts only credit or debit cards. For a subscription made through Claude for iOS or Claude for Android, the available payment options are determined by the Apple App Store or Google Play.